In her second week as a marketing analyst at a retail chain, Amara finds a sales dashboard and cannot tell who is responsible for it, whether its numbers are reliable, or which rules govern its use. DataHub's MCP server, available through the DataHub plugin in the Claude marketplace, is described by DataHub as handling this in two steps. First, an AI agent searches across datasets, dashboards and pipelines to locate the asset. Then it pulls four kinds of information about what it found: ownership, governance policies, quality signals and documentation. DataHub's listing says the aim is to understand what you are looking at. For Amara, those four kinds of information match her questions about who owns the dashboard, how trustworthy it is, what policies apply and what has been written about it.